Before giving up on a starter company that won't resolve, Claude should retry it under its listed alias, for example "Runway AI, Inc." for Runway ML. Two further steps always apply to a sector's starter list: widening it through `get_competitors_from_identifiers` and checking it through `get_info_from_identifiers`. These rules come from `sector-seeds.md` in the S&P Global plugin's funding-digest skill, which says its seed companies were all validated against S&P Global's identifier system yet are no more than a place to begin.